Newly appointed as a Maintainer in the Model Context Protocol (MCP) project, a backend developer now has write access to his area's repository. He spots a small fix and figures he can push it straight in and skip the wait.

MCP asks him not to. Maintainers, Core Maintainers and Lead Maintainers should all follow the same contribution process that external contributors use, rather than changing repositories directly. Even Core Maintainers, who have admin access to all MCP repositories, go through the same pull-request workflow as outside contributors.

The reason is visibility. A change submitted through the normal process shows other people what the author intends, and it gives them a chance to discuss it. So the developer opens a pull request for his fix, just as he did before he held the role.